**Decision guide: does Franklin Templeton Funds and Insights fit the request?**

Franklin Templeton Funds and Insights is a connector in the Claude marketplace. These questions match common requests against what its listing states.

**Does the request involve a client's account?** If so, this connector does not fit. Client accounts, holdings and transactions are all things that it does not access.

**Does the request involve placing an order?** The connector does not execute trades. Its two tools, `get_ft_query_funds` and `get_ft_search_insights`, are both read-only: they fetch information and make no changes.

**Is the user asking what they personally should invest in?** The content is informational, and the listing says that it is not personalized investment advice.

**How recent is the research being sought?** Coverage of insights, meaning Franklin Templeton's published investment insights, is currently focused on the last three months according to the listing. Recent research is the better match.

**Does the user know the exact fund name?** An imprecise name can still be a starting point. The listing says that an ambiguous fund name causes the connector to return candidates, and the user then chooses the intended fund and share class before going further.

**Does the user want to trace an answer to its origin?** The listing says that responses come with the available source links, dates and disclosures.

A request for public fund information, fund document links or recent published insights falls within the connector's stated scope. A request that needs account data, a trade or personalized advice falls outside it.